A user of Anthropic's `employment-legal` plugin who wants actual termination review triggers, with high-risk flags drawn from earlier memos, needs the longer setup. It also brings in offer-letter and severance templates, handbook supplements for specific states, defaults for worker classification, and integration with a leave tracker. Stated as 15 minutes, this is the full path of the `cold-start-interview` skill in the claude-for-legal repository. Upgrading is possible whenever the user likes through `--full`, while `--redo <section>` repeats a single part:

```
/employment-legal:cold-start-interview --full
/employment-legal:cold-start-interview --redo <section>
```